Three charsets are accepted in the `Content-Type` header of a Plugins API upload or `validate_archive` request: UTF-8, ISO-8859-1, and US-ASCII. Leaving the charset out entirely also works. When a client of this Claude Enterprise API names any other charset, the fix is to drop it or switch to an accepted one. The failure shows up as status `400` with the error code `unsupported_charset`.